**Q: I maintain an MCP SDK and want the context. Which other protocol changes drove the tasks redesign?**

SEP-2663, the Model Context Protocol (MCP) Tasks Extension proposal created on 2026-04-27, credits two influences. One is implementation feedback gathered since the experimental `tasks` feature shipped in `2025-11-25`. The other is a set of base protocol changes that it lists as included in the `2026-06-30` specification:

- SEP-2260: Require Server requests to be associated with a Client request
- SEP-2322: Multi Round-Trip Requests
- SEP-2243: HTTP Header Standardization for Streamable HTTP Transport
- SEP-2567: Sessionless MCP via Explicit State Handles
- SEP-2575: Make MCP Stateless

SEP-2663 is Final and frozen as accepted, so use the current MCP specification and its changelog for present requirements.